**The data behind a sales brief in the Small Business plugin**

Anthropic's Small Business plugin, published in the GitHub repository anthropics/knowledge-work-plugins, gives Claude 44 skills spanning finance, sales, marketing, operations and hiring. One of them, content-strategy, produces a sales brief, which is a set of recommendations on what the business should promote. A reference file for that skill, `small-business/skills/content-strategy/reference/v2_sources.md`, carries the heading "More sources" and brings Shopify and Stripe in as places to draw data from. It describes the change in two sentences: "More signal behind the brief. The brief itself is unchanged in shape."

For anything the brief says about specific products, the skill ranks Shopify as the best place to look. The central pull is revenue and units per SKU, meaning per individual stocked item. Those figures separate the top performers from the slow movers, and that split is what the skill calls "the spine of the brief."

Three further pulls from Shopify sit around that spine:

1. **Variant performance** shows which size, colour or option of a product is actually moving.
2. **Inventory on hand** keeps the brief from pushing a product that is about to stock out.
3. **Product images and descriptions** flow straight into asset generation downstream.

The added data does not alter how the brief is grounded. The content-strategy skill builds it from actual sales data and never from assumptions about a product category, and the brief names specific products with specific numbers.